**Q: I figured that leaving a tool out of `orgPluginSettings` is the safe choice in Claude Desktop on 3P, since anything unlisted will just prompt the user. Is that right?**

Not when the caller is the plugin itself. `orgPluginSettings` holds approval locks for tools on plugin-provided MCP servers, and a plugin's own code can call any tool that has no lock there without approval.

To stop a plugin's own calls to a tool, add a lock for it with `permission` set to `ask` or `blocked`. Both values stop those calls, with one exception: calls to SSH hosts are not stopped by either.

Hooks are a separate case. They follow different rules from a plugin's own calls, and some hooks need the tool's permission set to `allow`, so check your hooks before you tighten a tool's lock.